# Troubleshooting the Level 2 evaluation in the Claude Cookbook RAG notebook

These entries apply to the Python notebook in the Claude Cookbook's retrieval augmented generation (RAG) guide, published July 2, 2024, at Level 2 (Summary Indexing). Figures come from its recorded run of 100 questions, with Claude 3 Haiku generating answers and Claude 3.5 Sonnet judging them.

**The progress bar slows sharply after "Evaluating Retrieval" completes.**
That slowdown is expected. Retrieval evaluation ran at about 16 items per second and ended in roughly 6 seconds. "Evaluating End-to-End" took about 4.5 to 5.5 seconds for each question, which projected to 7 to 9 minutes. A full run may also hit rate limits depending on your usage tier, and you can skip the full end-to-end evaluation to conserve tokens.

**Retrieval scores drop early in the run.**
The lines printed every 10 items are running averages of precision, recall and Mean Reciprocal Rank (MRR), and they moved widely at first. MRR stood at 0.85 after 10 items, 0.67 after 20 and 0.77 after all 100. Judge the retriever by the line that begins `Processed 100/100 items`.

**An answer that looks half right counts as wrong.**
The judge's verdict is binary. Claude 3.5 Sonnet marked one answer `<is_correct>false</is_correct>` because it covered only one of the two key points in the reference answer, even while describing it as partially correct.

**The averages don't show which questions failed.**
Per-question results are written by this line:

```python
df.to_csv("evaluation/csvs/evaluation_results_detailed_level_two.csv", index=False)
```

Each row has `question`, `retrieval_precision`, `retrieval_recall`, `retrieval_mrr` and `e2e_correct`, so you can check how retrieval scored on the questions whose answers were marked incorrect. The message printed right after the save names `evaluation_results_detailed.csv`, but the file on disk carries the `_level_two` suffix.